# Practice problems: latency levers on the Claude API

A *lever* is a change intended to shorten a wait in a Claude API application.

**Problem 1.** A support agent's backlog lists four ideas: keep-alives, concurrent subagents, a longer cache duration and a larger model. How many of them cost money?

*Answer.* All four. The other paid levers are fast mode, pre-warming, hedged requests and a higher effort level, making eight. For each, the increase over today's cost per task is read from its current documentation page.

**Problem 2.** An engineer writes down a limit for the longer cache duration. The live page failed to load, so the value came from a stored prompt caching reference. What is missing?

*Answer.* A statement that the fetch failed, and the label "cached, not verified". A lever's availability, parameters, limits and price are normally confirmed on its live page, and dollar amounts on the live pricing page.

**Problem 3.** Test spending is approved. One design sends 40 requests and another sends 400; either can show whether concurrent subagents help. Which is recommended, and what is stated first?

*Answer.* The 40-request design, as the cheapest run that answers the question. One line states what will run, the request count, the approximate duration, and the credential variable and base URL.

**Problem 4.** A candidate shortens the whole task, which is the chosen target, but delays the first visible output, which users also watch. Nobody set a worst acceptable value for that output. Does the candidate meet the limits?

*Answer.* No. Without a stated value, the second wait is held to no worse than today. Relaxing that limit is the application owner's decision.